**Putting competitor numbers on a common basis**

For a side-by-side comparison to hold, period, definition and currency have to match across companies. A company's figures in another currency are converted to USD, and the exchange rate and date are recorded. Each metric is defined the same way for every competitor. One fiscal year is used for all of them, and where a figure covers a different period the deck says so openly, for example by labelling "H1 2024" against "FY24". Anthropic's `competitive-analysis` skill in the anthropics/financial-services repository lists these requirements under data comparability.